**Avoiding duplicate skill uploads across a Claude team**

When several colleagues need the same skill, each of them does not have to upload the file personally. On Claude Team and Enterprise plans, an owner can upload it once through organization settings, and the whole organization then has it. Members see the provisioned skill by opening Customize > Skills in Claude.